**We're on Claude Platform on AWS. To add a workspace to a telemetry destination, do I just call api.anthropic.com with a bearer key like my colleague does?**

No, both the host and the authentication differ. On Claude Platform on AWS, you send the POST to the regional `aws-external-anthropic` host and sign it with AWS SigV4 using your AWS credentials:

```bash
curl https://aws-external-anthropic.$AWS_REGION.api.aws/v1/organizations/telemetry_destinations/$DESTINATION_ID/workspaces/$WORKSPACE_ID \
    -X POST \
    -H 'anthropic-version: 2026-10-21' \
    --aws-sigv4 "aws:amz:$AWS_REGION:aws-external-anthropic" \
    --user "$AWS_ACCESS_KEY_ID:$AWS_SECRET_ACCESS_KEY" \
    -H "x-amz-security-token: $AWS_SESSION_TOKEN" \
    -H "anthropic-workspace-id: $ANTHROPIC_AWS_WORKSPACE_ID"
```

`$DESTINATION_ID` is the destination (`tdst_...`), and `$WORKSPACE_ID` is the workspace being added to its list (`wrkspc_...`). The `anthropic-workspace-id` header takes a separate variable, `$ANTHROPIC_AWS_WORKSPACE_ID`. The region appears twice, in the hostname and in the `--aws-sigv4` string.